`powershell.exe` can serve as the command of a Claude Code `Notification` hook on Windows:

```json
{
  "hooks": {
    "Notification": [
      {
        "matcher": "",
        "hooks": [
          {
            "type": "command",
            "command": "powershell.exe -Command \"[System.Reflection.Assembly]::LoadWithPartialName('System.Windows.Forms'); [System.Windows.Forms.MessageBox]::Show('Claude Code needs your attention', 'Claude Code')\""
          }
        ]
      }
    ]
  }
}
```

This opens a dialog box rather than a notification in the corner of the screen, so the dialog can end up behind the terminal window. If you run Claude Code inside WSL, `powershell.exe` must be available on your `PATH` through Windows interop.